**Question: I assumed Claude Code Review automatically checks every pull request as soon as it's opened, drafts included. Is that right?**

Not quite. Each repository has a **Review runs** setting that chooses when its pull requests get reviewed. The three options are **Once after PR creation**, **After every push**, and **Manual (@claude review)**.

Drafts aren't included in automatic reviews, and neither are pull requests from forks. That holds whichever of the three options is selected. Someone with write access to the repository can still get a draft or fork pull request reviewed by commenting `@claude review` on it. An Owner or Claude Ship admin changes **Review runs** in **Organization settings > Claude Ship** on claude.ai.